Two candidates compared notes after joining the same company. One had received a polished deck and a warm email from the product team, while the other got a terse message from finance. Rhiannon, who leads talent acquisition, wants that gap closed without rewriting everyone's materials herself.

She has already built a custom skill in Claude Cowork called `/offer-package`, saved from a finished task with this prompt:

```
Make what we've done in this task so far into a skill called /offer-package.
```

The skill carries her offer template, her email tone, and her branded deck layout. Sharing it with teammates is the next move. Every recruiter and hiring manager who uses it produces the same quality of offer artifact, and candidates get a consistent experience regardless of which team is closing them.